**How to get started with Claude for Outlook**

Claude for Outlook is an add-in that brings Claude into Microsoft Outlook. These steps apply to someone who has not installed it before.

1. **Confirm the mailbox type.** The mailbox must be on Exchange Online. This condition holds on every Outlook client that the add-in supports.
2. **Check the client.** The supported clients are Outlook on the web, new Outlook on Windows, classic Outlook on Windows, and Outlook on Mac.
3. **Check the subscription for Windows or Mac.** Outlook on Windows and Outlook on Mac both need a Microsoft 365 subscription.
4. **Install the add-in.** Claude for Outlook is installed from the Microsoft Marketplace.
5. **Put it to work on mail.** Anthropic lists three tasks that Claude can do in Outlook: triaging unread mail, summarizing long threads, and drafting replies.
6. **Decide about voice.** Claude can write replies in the user's own voice, provided the user lets Claude learn that voice.
7. **Look for drafts in the compose pane.** A reply that Claude drafts is left there unsent.

Claude for Outlook is available on all paid plans, so a paid Claude plan is the other thing to have in place before installing.